Expiry of a short-term API key, a token generated from AWS credentials for Claude Platform on AWS, follows a simple rule. The default lifetime is 12 hours, and the actual lifetime is capped at whichever is smallest: the duration you request, the expiry of your AWS credentials, or 12 hours. Renewal is up to your code, because the SDK has no automatic refresh for these keys. Once a token has expired, generate a fresh one and construct a new client with it.